A test request is how zero data retention (ZDR) setup on Amazon Bedrock settles the models that the `bedrock-mantle` allowed-modes check didn't find. Send it after the account's retention mode is `none`, one for each such model. In that mode, Amazon Bedrock blocks any model that would store requests or responses, so getting an answer shows that the account can use the model with ZDR. A `ValidationException` about the retention mode instead means restoring the earlier mode and contacting your Anthropic account team.